**Design note: what a Claude Tag pilot exposes**

This note is for a team on a Team or Enterprise plan piloting Claude Tag, Claude working in Slack channels. Pairing is the step that links the Claude organization to a Slack workspace.

*Starting access.* Pairing creates a new participant in Slack, tied to the Claude organization. It inherits nothing from the Slack admin who installs the app, the Owner who redeems the pairing code, or any member's connected tools. External systems stay out of reach until someone adds connections, which are Claude Tag's own sign-ins. An Owner can add them, and on Enterprise so can a Claude Tag admin or a channel manager.

*Members' own tools.* Personal connectors on claude.ai follow a separate path, and each user controls their own. A person's connectors work in that person's one-to-one direct messages with Claude Tag. They come into play in a channel or group DM only for that person's own tasks and only after the person allows it.

*Reach across channels.* The pairing applies to the entire workspace, so selecting a few channels at launch does not confine Claude Tag to them. It joins the public channels chosen on the Launch step, if that step lists any, and members can then add it to other channels one at a time. It joins unprompted only where an admin has created an auto-join channel-name rule. A pilot that must stay in chosen channels should limit Claude Tag to specific channels.

*Watching cost.* Pilot leads who can view the Analytics dashboard can follow Analytics › Claude Tag, a read-only page that breaks spend down by channel and by kind of work and shows both the amount to date and the projection.